A home-made alert at a dental lab pages the on-call developer whenever the tunnel proxy logs something other than success. It fired while a technician was opening the new case-tracking connector in claude.ai for the first time, and the line showed status `401`.

On a Claude Enterprise MCP tunnel, that result is expected. The `status` in a `request completed` line of the `mcp-proxy` log is your MCP server's response, and `401` is normal before the user has signed in to the connector. The technician should click **Connect**, sign in, and then ask Claude to use a tool.

The line for that tool call is the one to judge. Status `200` or `202` means the tunnel works. If no line appears for the call, or it carries another status, the developer needs to find where the request failed, using the MCP tunnel troubleshooting steps.